**Q: How does the cookbook router handle a ticket that overlaps two teams, say a wrong charge tied to someone's plan?**

The sample output includes that case. In the Python routing example of the Claude Cookbook recipe "Basic workflows" (December 19, 2024), a customer reported a $49.99 charge on her credit card when she thought she was on the $29.99 plan, and she asked for an explanation and an adjustment if it was a mistake. From the options billing, technical, account and product, the selector call chose `billing`. Its recorded reasoning noted that the ticket touched on account plans but that the core issue was charges and payment processing. This shows one recorded run of a demonstration, and the recipe is not production code.